An office manager keeps a running list of software updates for his staff and files each one by product and feature. He has heard that people can now save copies of documents shared with them in Claude and wants to file the update correctly. The claude.com changelog listed it on December 2, 2026 under the title "People you share Claude Docs with can now export them." Its product label was Claude and its feature label was Artifacts, so he records it under those two names. In his one-line summary he notes that people can export most Claude Docs shared with them at any access level, including people outside the organization, using Export and one of six formats: Word, PDF, Markdown, HTML, plain text, or Google Docs.